The head of sales at an acquiring company plans to sell the target's products into new regions and to set prices freely. He asks whether any of the target's contracts stop it from dealing with others or promise a customer special pricing.

The "M&A Diligence — Standard" schema in Anthropic's claude-for-legal repository (corporate-legal plugin, tabular-review skill) splits these questions across two columns. `exclusivity` covers restrictions on competing or contracting with others. `most_favored_nation` covers most-favored-nation (MFN) or pricing protection clauses.

```yaml
- id: exclusivity
  label: "Exclusivity / Non-Compete"
  type: classify
  options: [none, exclusive_supplier, exclusive_customer, non_compete, non_solicit, territory_restriction, most_favored_nation]
  prompt: "Does the agreement restrict either party from competing or contracting with others?"

- id: most_favored_nation
  label: "MFN / Pricing Protection"
  type: classify
  options: [none, mfn_pricing, price_matching, benchmarking_right]
  prompt: "Is there a most-favored-nation or pricing protection clause?"
```

`most_favored_nation` thus appears both as an exclusivity option and as its own column.